**My Azure app gets "Authentication failed" from the Claude API token exchange and nothing else. I've been staring at the response body for an hour. Where's the real error?**

It isn't in the body. When a Workload Identity Federation exchange of a Microsoft Entra token fails, the Claude API returns an opaque `401` `authentication_error` whose message is just `Authentication failed`. The deny reason is shown in the Claude Console, on the authentication history page at `platform.claude.com/keys/workload-identity?tab=history`. Start there.

Next, decode the Entra token your workload sent and compare its claims with your Anthropic configuration. The most common Azure-side causes are an issuer URL that differs from `iss`, a token lifetime longer than the issuer accepts, a rule audience that differs from `aud`, and a rule that matches on a claim name the token lacks.